**Weekly pipeline summary, automated?**

Want one posted Mondays from our CRM. Also need to know who can turn it off.

**Answer:** Ask Claude Tag, the Claude you mention as @Claude in a channel, to set it up as a routine. A routine is a task Claude runs on a schedule, and a pipeline digest or review drawn from the CRM every Monday is a fitting one. Make the request in your team's sales channel, which needs the CRM connection. For example:

```
@Claude post a pipeline digest from the CRM in this channel every Monday.
```

Turning it off isn't limited to the person who created it. Anyone in the channel can later list the routine or disable it by name.